To have a say before a particular tool runs in Claude Managed Agents, a developer configures that tool so its calls pause for approval. Each call then arrives on the event stream marked `evaluated_permission === 'ask'`, and the session idles until a `user.tool_confirmation` from the client allows or denies it. One caution concerns async tools, where the waiting is confined to the call itself, so a client cannot count on seeing the session go idle. The configuration that produces this behavior is `permission_policy: { type: 'always_ask' }`.